A new hire on a plant nursery's garden-planning app is asked to write the first Claude call for a pod on the company's self-managed Kubernetes cluster. He searches the manifests for a key to pass in and finds only IDs and a file path.

The pod uses Workload Identity Federation (WIF), where its projected service account token is exchanged for an Anthropic access token. The Anthropic Python SDK needs no credentials in the constructor, because it reads `ANTHROPIC_IDENTITY_TOKEN_FILE`, `ANTHROPIC_FEDERATION_RULE_ID`, `ANTHROPIC_ORGANIZATION_ID`, `ANTHROPIC_SERVICE_ACCOUNT_ID` and `ANTHROPIC_WORKSPACE_ID` from the pod's environment.

```python
import anthropic

client = anthropic.Anthropic()

message = client.messages.create(
    model="claude-opus-5-6",
    max_tokens=1024,
    messages=[{"role": "user", "content": "Hello, Claude"}],
)
print(next(block.text for block in message.content if block.type == "text"))
```

The request goes to `claude-opus-5-6`. The last line walks `message.content` and prints the first block whose `type` is `"text"`.